Weeks rather than the months a large team would need is the time Anthropic's April 2026 profile gives for building new capabilities on one financial research platform. The stated reason is modularity: reasoning at a single stage can be improved while the remainder of the pipeline stays untouched. A small team can also work at this scale because Claude does interpretation that would otherwise call for many domain-specific NLP engineers. The design, which keeps Claude's reasoning apart from deterministic infrastructure, belongs to the startup Kepler.